**Troubleshooting: a managed settings change hasn't reached a running Claude Code session**

*Symptom:* You changed your organization's Claude Code policy, and a developer's open session still behaves as before.

**1. The delivery schedule hasn't come around yet.** Most changes apply without a restart, at the pace of the mechanism that delivers them. Server-managed settings are polled hourly, MDM or OS-level policy and the Windows HKCU registry are checked every 30 minutes, and file-based settings reload when a file changes.

**2. The key only applies at session start.** `forceRemoteSettingsRefresh`, `requiredMinimumVersion`, some server-managed settings, and some user-editable keys wait for the next session start. Ask the developer to begin a new session.

**3. You added or edited `policyHelper`.** This delivery-control entry takes effect at the next launch. If the helper still doesn't run after a relaunch, check whether server-managed settings shadowed it at that launch. In that case it runs as soon as a fetch reports that those settings were removed.

**4. The change is waiting for approval.** Certain server-managed changes, such as a hook or an `env` variable, need approval. When Claude Code asks for it, the change stays pending until the developer approves. Some kinds of sessions apply such a change without asking.

**Background on server-managed policy.** The policy is held by Anthropic's servers, or by your gateway if you run one. Claude Code keeps a local cache of it and can apply that cache at startup.

To see which managed source a machine is using, run `/status` in Claude Code in a terminal and read the setting sources it lists.